**Systems that Claude for Financial Advisors connects to**

Claude for Financial Advisors, Anthropic's plugin for advisory practices, connects to custodian, portfolio, planning and CRM (customer relationship management) systems. The named systems are Addepar, BlackRock, Charles Schwab, Envestnet, iCapital, Orion, SS&C Black Diamond, Vanguard, Wealthbox, Wealth.com and Zocks. The plugin also works with Microsoft 365, Salesforce, Docusign and Box. Anthropic says the directory of connectors keeps growing.